**`application_type` in MCP Dynamic Client Registration**

`application_type` is a value that Model Context Protocol (MCP) clients specify during Dynamic Client Registration. The 2026-07-28 revision of the MCP specification required clients to set an appropriate one (SEP-837), in order to avoid OpenID Connect redirect URI conflicts. That revision also deprecated Dynamic Client Registration in favor of Client ID Metadata Documents, while keeping it available for authorization servers that do not support them.